Where does the OAuth client secret go when a Go program creates an MCP OAuth credential in a Claude Managed Agents vault? It sits among the refresh settings, `anthropic.BetaManagedAgentsMCPOAuthRefreshParams`, under the `TokenEndpointAuth` field. One way to supply it is to set `ClientSecret` on the beta struct `anthropic.BetaManagedAgentsTokenEndpointAuthPostParam` and pass a pointer to that struct as the union's `OfClientSecretPost` variant.

```go
secret := &anthropic.BetaManagedAgentsTokenEndpointAuthPostParam{
    ClientSecret: "abc123...",
}
endpointAuth := anthropic.BetaManagedAgentsMCPOAuthRefreshParamsTokenEndpointAuthUnion{
    OfClientSecretPost: secret,
}
```